**Case study: replaying a help-desk ticket through the Claude Messages API**

A team wanted Claude to draft replies to help-desk tickets from a Python job using the Anthropic SDK. Each ticket was a thread of customer notes and agent answers, mapped to the `user` and `assistant` roles.

Their first decision was how much to send. The API retains no conversation between calls, and the team was not using a message thread, the exception to resending, so every request included the ticket from its first note onward.

Two irregular shapes turned up. Customers often wrote twice before anyone answered, which needed no cleanup, because consecutive messages of one role are allowed and the API merges them into one turn. Some tickets opened with an automated agent greeting, which did need handling, because the first message must be `user`. The job dropped the greeting.

```python
response = client.messages.create(
    model="claude-opus-5-6",
    max_tokens=1024,
    messages=[
        {"role": "user", "content": "The export button does nothing."},
        {"role": "user", "content": "It also fails after a restart."},
        {"role": "assistant", "content": "Which file format did you pick?"},
        {"role": "user", "content": "CSV."},
    ],
)
record = response.to_dict()
```

The code that stored drafts worked with ordinary Python dictionaries, so the job called `to_dict()`, which converts the message into a plain dict.

A later request was to insert an instruction midway through a ticket. Mid-conversation system messages cover this: entries with `role: "system"` placed in `messages`. No beta header is involved, but they are accepted only on supporting models, so the team made model support a precondition for the feature.